**Q: When a chart gets pasted into a pitch slide, it comes in tiny and brings the underlying numbers with it. What does Anthropic's guidance for Claude say to do?**

The pitch-deck skill in Anthropic's financial-services GitHub repository lists both problems as common failures in populating investment banking templates. A tiny pasted chart should be resized until it fills the designated area on the slide, and only the chart should be pasted. Source data arriving with the chart is prevented at the copy step, by selecting only the chart object before copying. For the sizing workflow, the skill points to its reference file `formatting-standards.md`.